# Review comments on a team runbook for Claude Code Remote Control

The draft under review tells teammates how to work on their computers from a phone or browser with Remote Control:

```text
1. Run `claude remote-control` in the project folder, then close the terminal.
2. Desktop users: add all your folders to the Folders list.
3. Put the laptop to sleep and start a session from your phone.
4. Send /model <name> from the phone to try a model briefly.
5. Set effort from the phone; it always applies.
```

**Step 1.** The command has to stay running for the folder to remain available. Remove "close the terminal".

**Step 2.** The Claude Desktop app marks every added folder as trusted, so add only trusted ones. The step also omits setting the Remote Control dropdown to **Continue and start new sessions** or **Only start new sessions** and leaving the app open. Anyone who doesn't see the dropdown should use the terminal.

**Step 3.** The computer must be awake. Please spell out the path: in the Claude app, open **Code**, tap the computer in **Devices** and choose the folder. At claude.ai/code, use the environment selector to choose the computer or folder under **Remote Control**, or the computer under **Other machines**; the folder shown beside the selector changes the folder. Then send the first message.

**Step 4.** Sent to an interactive session, `/model <name>` also changes the default for new sessions. The device's model control affects only the current session and suits a trial. Note the requirement of Claude Code v2.1.238 or later.

**Step 5.** "Always" is wrong. `/effort` and the effort control apply unless `CLAUDE_CODE_EFFORT_LEVEL` pins a level, which the session then keeps. The effort control requires v2.1.234 or later on the computer.